One prompt in, one reply out: that exchange with Claude takes two statements in Ruby once the `anthropic` gem is loaded. The first creates a client. The second wraps the prompt in a hash whose symbol keys say who is talking (`role:`) and what is said (`content:`), places that hash in an array, and submits it with a model and a max-tokens value. In the Anthropic Ruby SDK these statements are `Anthropic::Client.new` and `client.messages.create`, shown here for `claude-opus-5-6`.

```ruby
require "anthropic"

client = Anthropic::Client.new
message = client.messages.create(
  model: Anthropic::Model::CLAUDE_OPUS_5_6,
  max_tokens: 1000,
  messages: [
    {role: "user", content: "Why do leaves change color in autumn?"}
  ]
)
```